**Q: Which callback URLs do Claude's Office add-ins use for Vertex AI sign-in and MCP connectors, and what's in the query string?**

A: Both flows use the OAuth 2.0 authorization-code grant, each with its own redirect:

- Google sign-in for Vertex AI redirects to `pivot.claude.ai/auth/callback`.
- MCP connector authorization redirects to the dedicated `pivot.claude.ai/auth/gateway-callback`.

In either case the URL contains two query parameters. The `code` parameter is a one-time authorization code, which is not an access token. The `state` parameter is a random value that the add-in generated before sign-in started. The code alone cannot be redeemed for a token, because the token endpoint also requires a secret held only by the add-in on the user's machine: a PKCE (Proof Key for Code Exchange) verifier for MCP connectors, or the organization's `client_secret` for Google.